**Q: What was Boris Cherny's point about programming getting complicated at Code w/ Claude London, and where do agents come in?**

In his keynote at Code w/ Claude London 2026, Boris Cherny, Head of Claude Code, suggested that programming had grown complicated over time. Layers such as compilers, typecheckers and build systems each pushed out the distance between "I have an idea" and "it runs". Anthropic's recap of the event said that agents are collapsing that distance again, because you describe a problem and the program shows up. It likened this to the calculator feeling, a reference to the TI-83 programs Cherny wrote in secondary school, "except the calculator can write a distributed system."